**I've been adding logging around the Claude API token exchange to catch the real error behind my Azure app's 401. Is there a better way to debug this?**

More logging of that response won't reveal the cause. When a Workload Identity Federation exchange is refused, the `401` `authentication_error` is opaque and says only `Authentication failed`. Work in two stages instead.

First, open the authentication history page in the Claude Console, where the deny reason is shown: `https://platform.claude.com/keys/workload-identity?tab=history`.

Second, decode the Microsoft Entra token that your app presented and compare its claims with your Anthropic configuration. The common Azure-side causes are an `iss` that differs from the registered `issuer_url`, a lifetime above `max_jwt_lifetime_seconds`, an `aud` that differs from the rule's `audience`, and a rule matching a claim the token lacks.